Five measures frame the choice among staffing options for the fictional TechStart Inc: monthly cost, 12-month total, runway impact, velocity and risk. Against the baseline of three US senior engineers hired together ($65K a month, $909K over 12 months), a cost-benefit summary table lists staggered hiring, contractors, a mix of 2 senior and 2 junior engineers, and an offshore/nearshore team. Those four alternatives are also scored out of 10, and staggered hiring ranks highest at 9/10. This comparison, made with sample data, appears in `hiring_decision.md`, a sample output report of the chief of staff agent example in the claude-cookbooks repository.